Step 7 of the prior-model procedure in Claude for Manufacturing's `adapt-prior-model.md` confirms that the original CAD model was left untouched. With a read-only call, Claude checks that the prior model's version number equals the one recorded at step 1. If the number moved, Claude is told to stop and tell the user at once, naming the model and giving both version numbers. Restoring an earlier version is the user's decision, made in Fusion, and never the skill's.